Admins deciding whether spend limits are working as intended or holding back their heaviest Claude Enterprise users can compare all members with the top 10% by spend, called power users. The measure is time at limit per active seat, shown for this month beside earlier months and projected forward. The group or limit type responsible for the largest share of that time is identified too. This view is the chart below the three metrics in "Blocked by a spend limit," on the Organization settings > Usage page of usage-based Enterprise plans.